A postdoc named Wen asks an AI for a statistical summary of her assay results and gets back a confident paragraph with no working shown. She can't tell how the numbers were reached, so she redoes everything by hand and saves no time.

The Claude Academy course AI Fluency for Scientists (beta) addresses this directly. One of its three stated learning outcomes is asking for answers you can check, with the code, the assumptions and the sources shown. The other two are getting help analyzing sensitive data without sharing the data itself, and handing off a whole workflow while testing whether the result can be trusted. For Wen, the checkable-answers outcome tackles today's problem, and the workflow outcome covers the step after it. The course is aimed at life scientists and teaches mostly through exercises in Claude.